Suppose an approved website name were quietly changed to resolve to the very machine running the sandbox. A backend developer with a local admin service worries about exactly this. Anthropic Sandbox Runtime (srt), which filters the network access of sandboxed processes through a proxy, has a resolved-address check for it. Before making a direct dial, srt compares the address that an allowed hostname resolves to against a denied set. A permitted name therefore cannot be pointed at loopback, at link-local addresses, at the host's own addresses, or at an IP listed in `deniedDomains`. The check has one condition that the developer must note: it precedes direct dials. When a connection leaves through `parentProxy` or `mitmProxy`, it relies on that hop to perform the equivalent check.